Desktop extensions are single-click installable packages for Claude Desktop, distributed as .mcpb files. Each one installs a local MCP server, meaning a Model Context Protocol server on the user's computer that links Claude Desktop to external data sources or tools. Desktop extensions take the place of configuring JSON files by hand and managing dependencies, so adding a local MCP server is as easy as adding a browser extension.